Suppose a team ships a new version of its internal MCP server with one extra tool and a changed input schema on another. A Claude Managed Agents (beta) self-hosted sandbox worker that wraps this server as custom tools took its tool list once, when it started. To catch up, the team repeats the `custom` tool declarations and then restarts the worker. The declarations can go on the agent itself, or on a session that is idle, through the operation known as updating the agent configuration.